A smart-home voice app announces "adjusting the thermostat" and then nothing changes in the house. Its developer defined a thermostat tool for the Claude API and expected the request to carry the action through.

Client-executed tools need the application to drive the agentic loop, the repeated exchange of tool calls and results, because the model can't run the application's code. This holds for user-defined tools like the thermostat one, and equally for Anthropic-schema tools such as `bash` or `text_editor`.

Every tool call is a round trip. Claude asks through a `tool_use` block, the app executes the thermostat command, the app reports back with a `tool_result` block in a new request, and Claude continues. The missing piece here is the code that performs those middle steps each time a call arrives.